Somebody has to run the isolated workspace, for example a container, in which an agent executes commands and edits files. Claude Managed Agents (beta) calls that workspace a sandbox and lets either party run it. When Anthropic manages it, the setup is named a cloud environment. When a worker program on your own infrastructure does the executing, the setup is named a self-hosted sandbox. Those are the only two environment types to pick from.